**Two-stage setup on Claude Opus 5.5, second stage fixed at `high` effort. Does paying more for stage one solve more?**

Not clearly. Anthropic worked this out task by task from its Claude Opus 5.5 runs on a SWE-bench Pro coding subset. In each policy, a first pass ran at one effort level (the setting that trades cost for intelligence), and its failures were retried at `high`:

| First pass | Solved | Cost |
| --- | --- | --- |
| `low` | 96.4% to 97.5% | about $0.17 USD |
| `medium` | 96.0% to 97.1% | about $0.24 USD |
| `high` | 96.9% | $0.31 USD |

The two ranges overlap, and the `high`-first score falls inside both, while the cost climbs with each step up. The ranges span different pairings of runs.